**Q: I'm planning to try a cheaper model first and bump up to a pricier one on failure, but I suspect repeated retries could wipe out the savings. Is that a real risk?**

Yes, and Anthropic's guide "How to prepare for AI-driven code modernization projects" warns about exactly that: "several cheap attempts can cost more than one expensive one." The escalation pattern itself is one the guide describes. A modernization workflow can move to a more expensive model when a less expensive one fails to meet the certificate, which is the set of conditions a change must satisfy to count as correct. The guide's caution is to analyze retry rates carefully during the pilot, the run on a small part of the codebase.